Trust in an AI's answers can be turned up or down by degrees instead of being fully on or fully off. People already treat a doctor this way, accepting advice to eat more carrots but probably seeking another opinion ahead of surgery. The phrase for this idea, "a dial you turn, not a switch you flip", comes from the Claude Academy video "Can you trust what AI tells you?"